Setup with Helm and setup with Docker Compose target different environments for a Claude Enterprise MCP tunnel, which connects private Model Context Protocol (MCP) servers to claude.ai. Helm deploys the tunnel stack, a few containers from Anthropic's published images, on Kubernetes. Docker Compose deploys it on a Linux host. Each path includes a test of a tool call, so you finish with a tunnel and a tested connector.